**Two people on my team want to pass a plugin between them. Do I have to distribute it as Owner every time?**

No. Members of a Claude Team or Enterprise organization can share a plugin they made with specific people without involving you. The control is **Skill sharing** in **Organization settings > Plugins & skills > Policy**. Despite its name, it covers both the skills and the plugins that members made, shared with specific people in your organization.

If your organization settings list **Policy** as its own page, open it and look for the switch named **Members can share plugins with each other**.

On Enterprise, a member with custom roles also needs the **Share skills and plugins with org members** capability, set on a role's **Capabilities** tab in **Organization settings > Roles**.